Priya runs the backend for a writing app that serves thousands of customers through Claude. Her team saved a record for each customer with Anthropic some months ago, and today a support ticket makes her wonder whether one customer's record holds the right name and country. She has the record's identifier, but her own database only shows what she meant to send.

The call she needs is Get User Profile, which sits in the beta part of the Claude API reference. A user profile is the record of an entity that a platform serves through the API, and this endpoint fetches one by its ID so that she can check the details stored for it:

```
GET /v1/user_profiles/{user_profile_id}
```

Priya replaces `{user_profile_id}` with the customer's profile ID, sends a GET request, and compares the returned details with the ticket.